**Q: What happens in the Zoom plugin's auto-activate example if I leave out the password and the user type?**

Both get filled in. `createUserAutoActivate`, an example function in the Zoom plugin for Claude (anthropics/knowledge-work-plugins), creates a Zoom user with the action `"autoCreate"`, which makes the user active immediately. A missing type defaults to 2, meaning Licensed, which the code's comment says is required for `autoCreate`.

A missing password triggers the helper `generateSecurePassword`. It takes 16 random bytes from Node's `crypto` module, encodes them as base64 and appends the fixed suffix `'!Aa1'`.

```javascript
// inside user_info
type: userInfo.type || 2,
password: userInfo.password || generateSecurePassword()
```

```javascript
function generateSecurePassword() {
  const crypto = require('crypto');
  return crypto.randomBytes(16).toString('base64') + '!Aa1';
}
```